**A header that is allowed and two inputs that aren't**

A client that sends the `compact-2026-09-04` beta header doesn't need to strip it when it starts using message threads, the Claude Messages API beta that holds a conversation server-side. The 400 errors come from the request body. With `thread` present, the API refuses both the `compaction` parameter and any `compaction` block that has a `signature`. No other kind of compaction produces that `signature`. Both inputs belong to compaction on demand, a feature that threads don't support.